Clicking **Try again** finishes the first recovery step for a user who is blocked by an IP allowlist, the beta feature that restricts a Claude Platform or Claude Enterprise organization to listed IP ranges. Before clicking, move to a network that the list includes, such as the office network or the VPN. The button isn't always shown. When it's missing, reload the page instead.